A developer tuning context editing (beta) on the Claude API may want to know a prompt's size after clearing before sending the actual message request. The token counting endpoint offers that preview when it receives the `edits` configuration along with the messages. In Python, pass `betas` and `context_management` to `client.beta.messages.count_tokens`, as in this example with default tool result clearing:

```python
response = client.beta.messages.count_tokens(
    model="claude-opus-5-6",
    messages=[{"role": "user", "content": "Continue our conversation..."}],
    betas=["context-management-2025-06-27"],
    context_management={"edits": [{"type": "clear_tool_uses_20250919"}]},
)
print(f"After clearing: {response.input_tokens}")
```